**Defined a custom `send_invoice` tool for Claude Managed Agents without a policy. Will the session stop and wait before I see the call?**

It won't pause. Custom tools default to `always_allow`, so the call reaches your application already marked `allow`. It arrives as an `agent.custom_tool_use` event, and the marking is in its `evaluated_permission` field.

Because a custom tool runs in your application rather than on Anthropic's side, acting on the permission outcome is your code's job. Read `evaluated_permission`, run `send_invoice` only if the call is allowed, and return the output in a `user.custom_tool_result` event. Custom tools also accept `always_ask` and `auto`, so a handler that checks the field keeps behaving correctly if you change the policy later.